A game studio's Ruby agent gets a reminder message injected after every reply. Since the tools programmer enabled history summaries, the reminder crashes the run at one particular message.

That message is the compaction response in the Anthropic Ruby SDK's beta tool runner (`compact-2026-09-04` beta), the summary that is about to replace the messages. While it is handled in an `#each_message` or `#each_streaming` block, `#feed_messages` raises an `ArgumentError`, and so does assigning `runner.params = …` with different `messages`. Other params can still be changed.

```ruby
runner.each_message do |message|
  if message.stop_reason == :compaction
    runner.params.update(max_tokens: 9999)
  else
    runner.feed_messages({role: :user, content: "Be more confident"})
  end
end
```

Pushing onto the messages array is no workaround, because editing it in place is not detected while a compaction is in progress. During a run, the runner notices message changes made through `runner.params = …` or `#feed_messages`.